A commerce agent that has just taken on a new flow gets a small first set of eval cases before it has a complete suite. Those cases go in the project's `evals/` directory, refer to ids from the user's own catalog, and follow the case shape given by the commerce-evals skill; the suite itself is left to `/author-commerce-evals`. This starter work is Step 4 of `/add-commerce-flow`, one of four commands in the commerce-builder Claude Code plugin from anthropics/commerce-agents.